Someone who wants crypto and blockchain analytics inside Claude, whether about a token, a wallet or Smart Money activity, can find a marketplace plugin built for that job. Coverage extends across Ethereum, Solana, Base, Hyperliquid and other chains. The plugin is called Nansen, and its page in the Claude marketplace is claude.com/marketplace/plugins/nansen.